**Is it either/or? I want my Claude Managed Agents agent to use my MCP server's tools, but I'm worried about losing Anthropic's agent toolset.**

You can have both in the same `tools` list. An agent that declares an MCP server also lists an `mcp_toolset` entry, and that entry can sit next to `agent_toolset_20260401`. Its `mcp_server_name` has to match the `name` given in `mcp_servers`. With the Anthropic Python SDK's beta API:

```python
agent = client.beta.agents.create(
    name="Inventory Agent",
    model="claude-opus-5-6",
    mcp_servers=[
        {"type": "url", "name": "inventory", "url": "https://inventory.example.com/sse"},
    ],
    tools=[
        {
            "type": "agent_toolset_20260401",
            "default_config": {"enabled": True, "permission_policy": {"type": "auto"}},
            "configs": [
                {"name": "web_fetch", "enabled": False},
                {"name": "web_search", "enabled": False},
            ],
        },
        {"type": "mcp_toolset", "mcp_server_name": "inventory"},
    ],
)
```

Under the `auto` policy shown, a call can pause for approval. Answer `deny` when nobody is watching, and never answer `allow` to every paused call.